`event.contentBlockDelta()` is the first of three calls that lead from a `RawMessageStreamEvent` to readable text in the Anthropic Java SDK. It yields the delta event, which carries an incremental piece of Claude's reply. Next, `delta().text()` on that delta event yields the text delta, and `textDelta.text()` finally returns the string.

```java
streamResponse.stream()
    .flatMap(event -> event.contentBlockDelta().stream())
    .flatMap(deltaEvent -> deltaEvent.delta().text().stream())
    .forEach(textDelta -> System.out.print(textDelta.text()));
```